**We uploaded ten plugin versions but count nine scan events. I thought every content scan posted one when it ended?**

Only scans that end with `status: completed` do. For Claude Enterprise plugins, the Compliance API Activity Feed emits `claude_plugin_security_scan_completed` for each of those, whatever the scan's `assessment` says. A scan that ends `errored` emits no event, which is one explanation for your missing tenth.

Two consequences follow. The presence of the event doesn't mean the version passed, since it fires for any assessment. Its absence doesn't mean the scan is still running, since an errored scan stays silent. To check a particular upload, get that version from the Plugins API and read its `content_scan`.